**Narrowing connector requests by member, connector or state**

An administrator of a Claude Enterprise organization might want only the undecided requests from claude.ai's connector directory that certain members made for certain connectors. The Claude API's beta List Connector Requests endpoint supports this by combining query parameters. Members are named by up to 100 `user_` IDs in `actor_ids[]`. Connectors are named by up to 100 `mcpd_` IDs in `directory_connector_ids[]`. The state goes in `status[]`, for example `status[]=pending`; `approved` and `denied` are the other values. All three are optional, and leaving out `status[]` includes every status.